**When one variant looks worse because of 429s and 529s**

Suppose two prompts are compared in an eval built on the Claude API, and one happens to run while requests are hitting 429 or 529 errors. If the harness never retries, that prompt collects failures unrelated to its quality. The same effect can make results from a particular time of day seem weaker. Both errors are transient, so the fix is to retry them, adding randomness to the wait between tries and limiting how many tries are made. That combination is jittered backoff with capped attempts.